`ant apply` (`ant` CLI 1.30.0 or later) treats the content of a resource file as the request body for that kind's create endpoint on the Claude API, written in YAML, JSON or Markdown. Skills are the exception. A skill is a directory with `SKILL.md` at its root, uploaded as one bundle. Here is `skills/pr-summary/SKILL.md`:

```markdown
---
name: pr-summary
description: Summarize a pull request's changes and risks in the team's review format.
---

# PR summary

List what changed, why, and anything a reviewer should look at closely, in three short sections.
```